Yuki was trying to work out why a coding session that she drives from her browser kept misbehaving. She had turned on detailed output and went looking for the log files in the folder named in a colleague's old notes, but found nothing new there.

She is using Remote Control in Claude Code, the feature that connects a session to a phone or browser, and its logs moved. Claude Code 2.1.326, released November 16, 2026, changed the Remote Control session debug logs written under `--verbose` to go to `~/.claude/child-logs/`. On that version she can list them with:

```bash
ls ~/.claude/child-logs/
```

The change covered the session debug logs that Remote Control writes when `--verbose` is passed. If Yuki has a script that gathers these logs for troubleshooting, she should point it at `~/.claude/child-logs/`.